An engineer at a freight brokerage has scattered print statements through the code around a load-matching agent. Three questions keep coming up: what did the agent do, what did the run consume, and can the activity appear beside the company's other service monitoring?

Claude Managed Agents (beta on the Claude API and Claude Platform on AWS) has a separate answer for each. For the first, the session viewer in the Claude Console shows what the agent did in a session, and it requires no code. For the second, the session object carries `usage` totals describing what the work consumed; the C# and Go SDKs spell this `Usage`. For the third, setting up OpenTelemetry tracing makes the session's turns, model requests and tool uses visible in the brokerage's own observability platform.

The engineer can replace the print statements with whichever of the three matches the question.